**How do I see what a Claude Managed Agents session is doing while it works toward an outcome?**

I gave my session a goal and a rubric. Is there any progress feed?

**Answer:** Read the session's event stream. In Claude Managed Agents (beta), an outcome is a described end result that a separate grader checks against your rubric, and two event families report on it. The `agent.*` events, such as messages and tool use, show the agent advancing toward the result. The `span.outcome_evaluation_*` events cover grading: how many iteration loops have run and how the grader's feedback process is going. Only outcome-oriented sessions emit that second family, so a purely conversational session won't produce them.